**Adding a sandbox column to a usage dashboard**

A dashboard for a Claude API application shows input and output tokens per Messages API response, and the team wants a third column for the code execution tool. The value is in the same response, next to `usage.input_tokens` and `usage.output_tokens` but nested one level deeper:

```json
"usage": {"input_tokens": 105, "output_tokens": 239, "server_tool_use": {"code_execution_requests": 1}}
```

The path to read for the new column is `usage.server_tool_use.code_execution_requests`.